A youth soccer league's app turns coaches' match notes into a result card. Its developer first modeled the result as a loose dictionary of labels to values, figuring Claude could choose whichever labels suited each match.

That design works against Claude's structured outputs, the feature that makes a response follow the JSON schema sent in `output_config.format`. A map, dictionary, or record type lists no keys, so Claude has none to fill. Every key of every object should be spelled out in the schema. With the Claude TypeScript SDK and Zod, the card names each field:

```typescript
import { z } from "zod";
import { zodOutputFormat } from "@anthropic-ai/sdk/helpers/zod";

const client = new Anthropic();

const MatchSchema = z.object({
  home_team: z.string(),
  away_team: z.string(),
  final_score: z.string(),
  went_to_penalties: z.boolean()
});

const response = await client.messages.parse({
  model: "claude-opus-5-6",
  max_tokens: 1024,
  messages: [
    { role: "user", content: "Extract the result: Hawks beat Otters 3-1 at home." }
  ],
  output_config: { format: zodOutputFormat(MatchSchema) }
});
```

Nested objects follow the same rule, so each of them lists its keys too.